**I'm drafting the note to staff about our Inference hooks pilot. Can I promise that every upload will go through while we're in shadow mode?**

Don't promise that if **Check files** is on. Shadow mode in Inference hooks (Claude Enterprise only) means your AI security server's deny verdicts block nothing, and requests proceed even if the server is unreachable. File checks, which are in beta and send your server a file frame for each covered upload, carry an exception: a few files are still refused in shadow mode. One example is when Anthropic can't read your organization's settings. A more accurate line for your note is that your security rules won't block anything during the pilot, though an occasional upload may still be refused for other reasons.